An interactive fiction editor offers a "rewind to chapter three" button that discards everything written afterward. The developer assumes that copying the conversation from an older reply will do it. The editor uses the SDK helper for message threads (Claude API beta, header `message-threads-2026-08-12`), which keeps the conversation on the server and continues it turn by turn.

The helper's copy method, `thread.fork()` in Python, can't rewind. A fork always starts from the whole conversation, not from an earlier response, so the unwanted chapters would come along. To drop later turns, use the params: `thread.params` holds the helper's fields and the full conversation. Cut `messages` back to the end of chapter three, then pass those params to the method that creates a helper. The result is a new thread that contains only the kept part of the story.